**Q: Reviewing a PR that adds a task budget to our Claude agent. What are the failure modes to look for?**

Check two things. The first is the size. A task budget is one token allowance shared by all requests in the loop, which the model sees counting down, and a value that is too tight can make the model stop early or scale the task down. Confirm that the number sits above what healthy tasks need and that the eval still passes. The second is whether the value ever changes while a task is running. A mid-task change invalidates the cache, so flag any code that raises or lowers the budget between requests of the same task and ask for it to be fixed at the start.